Claude Science is token-intensive, according to Anthropic. Scientists routinely run several long agentic analyses in parallel, and heavy users consume at a rate comparable to heavy Claude Code use. Anthropic therefore tells organizations to plan usage limits accordingly and to expect heavy individual users to need Max- or Ultra-tier limits. Users can monitor their consumption from inside the application under Settings → Usage.